`EVENT_URL/api/config` is the endpoint an Agent Battle host checks when the projector's cast view stops updating and refreshing the browser tab has not helped. Agent Battle is Anthropic's Claude Managed Agents Minecraft workshop. If the endpoint does not respond, the host restarts the service from the hosting dashboard. On Fly, that means the web UI button or:

```bash
fly apps restart <app>
```

Bots reconnect within seconds of the restart, and scores are not lost, because a snapshot is kept on disk or on a volume.